**Q: A partner company sent us exported Claude Haiku 5.5 transcripts, thinking blocks and all. Can we continue those chats from our own Claude API account?**

The thinking blocks will work for you only if your account is linked to the one that produced them. Thinking blocks from Claude Haiku 5.5 work in the account that produced them, or in an account linked to it, and nowhere else. This is a change from Claude Haiku 4.5.

The recommended approach for stored conversations is to replay each one through the account that produced it. The restriction matters only when stored conversations are replayed through a different account, as in your case. A team that creates and replays its conversations in a single account is unaffected.